**`agent.custom_tool_use` from a workflow run's thread**

`agent.custom_tool_use` tells a Claude Managed Agents (beta) client that a thread has called one of its custom tools. When that thread belongs to a dynamic workflow run (work the agent spreads over many threads), the event itself is the cue to respond. The same applies to `agent.tool_use` and `agent.mcp_tool_use`. Holding the answer until a `session.status_idle` with `requires_action` shows up is a mistake: as long as the run's other threads are working, the session remains `running` and emits no idle event.